A figure written as (2.3%) shows two conventions at once: parentheses mark a negative, and percentages carry one decimal place. Fiscal years follow a related rule, naming real years like FY2024, FY2023 or FY2022 and never relative ones such as FY-1 and FY-2. All three formatting rules come from the tear-sheet skill in the partner-built S&P Global plugin, found in the anthropics/financial-services GitHub repository.